Marisol runs the backend for a tutoring company. She wants her server to stop a request before it reaches Zoom when the caller lacks the right permissions, and she wonders whether any written guidance exists for that.

The Zoom plugin for Claude, a partner-built plugin in the GitHub repository anthropics/knowledge-work-plugins, includes a reference file at `skills/general/references/authorization-patterns.md`. It covers permission validation middleware (code that checks a request before the route handler runs) and role-based access control for Zoom API integrations.

One note at the top matters for how Marisol reads it. The file says its contents are "implementation patterns for YOUR application" and that they "are not Zoom's internal authorization mechanisms." They are examples of how to structure authorization logic in her own backend, so she treats them as code to adapt for her server and not as a description of how Zoom works internally.